Stable is the status of the Files API on each of the four platforms that support it. Those platforms are the Claude API, Claude Platform on AWS, Claude Models on Google Cloud (Anthropic managed), and Microsoft Foundry (hosted on Anthropic). On all four, the feature lets a developer upload a file once and refer to it by `file_id` in later requests.